**One PHP service of ours talks to both old and new Claude models. Can a single `thinking:` setting cover them all, or do I have to branch?**

Branch on the model. With the Anthropic PHP SDK, Claude Fable / Mythos 5/5.1/5.2, Opus 4.6+ and Sonnet 4.6+ should use adaptive thinking, the mode in which Claude itself decides when and how much to think. Older models take a fixed thinking budget in tokens, which must be at least 1024 and below `maxTokens`.

```php
// Fable / Mythos 5/5.1/5.2, Opus 4.6+, Sonnet 4.6+
$thinking = ['type' => 'adaptive'];

// Older models, e.g. with maxTokens: 16000
$thinking = ['type' => 'enabled', 'budgetTokens' => 4000];
```

Avoid using the budget form as the shared default: Opus 4.7+, Sonnet 5+ and Fable / Mythos 5/5.1/5.2 answer it with a 400, and it is deprecated on Opus 4.6 and Sonnet 4.6.